**Auto-fix on a project thread's pull request**

Auto-fix is turned on by default once a cloud thread (a project task running as a cloud session) in Claude Code Projects opens a pull request. That is true whether or not auto-fix is on for your other cloud sessions. While watching the pull request, the thread pushes fixes when CI fails, addresses review comments, and replies in the thread when checks pass and the pull request is ready for you. You can tell it to behave otherwise. Projects are in public beta on Pro, Max, Ultra, Team, and Enterprise plans.